To get Google credentials into its Claude calls, a beekeeping-supply shop's Python script fetches an access token itself, assembles a URL from strings and posts JSON. The script drafts answers to customer questions, and its owner is tired of maintaining that plumbing.

For Claude Models on Google Cloud (Anthropic managed), the Python SDK has a ready client, currently in beta. It ships in the `google_cloud` extra of the `anthropic` package:

```bash
pip install -U "anthropic[google_cloud]"
```

```python
from anthropic import AnthropicGoogleCloud

client = AnthropicGoogleCloud()
```

The client builds the endpoint from its project, workspace ID and location values, so the hand-made URL can go. From there it is called the same way as `Anthropic()`, for example `client.messages.create(...)` or the `client.beta.sessions.*` methods. The platform has per-feature limits, so the owner should confirm that a feature is available before relying on it.